**If a Claude prompt cache entry lasts 5 minutes, does a busy chatbot pay to rebuild it every 5 minutes? And can I wipe it between test runs?**

Steady traffic keeps the entry alive. Five minutes is the default minimum lifetime (TTL), and it is refreshed each time the cached content is used, so the clock restarts on every read. Where gaps between requests make 5 minutes too short, Anthropic also offers a 1-hour TTL.

Wiping isn't possible: Claude API prompt caching has no way to clear the cache manually. Cached prefixes expire on their own after a minimum of 5 minutes of inactivity. Because that figure is a minimum, an entry may not vanish at exactly the five-minute mark.